**Q: We haven't hooked up any salary survey tool. Where would Claude get its numbers when I run /comp-analysis from Anthropic's HR plugin?**

Without a compensation data tool, the skill tells Claude to use web research, public salary data and the context that you provide. If a tool is available, which the skill refers to by the placeholder `~~compensation data`, Claude is told to pull verified benchmarks instead. One instruction applies in both cases: "Always note data freshness and source limitations." So whether the figures come from a connected tool or from public sources, the analysis is supposed to say how fresh the data is and where its sources fall short. The skill is in the anthropics/knowledge-work-plugins repository.